**Q: I assume the sandboxing behind Claude Code is proprietary and Anthropic keeps it to itself. Am I wrong?**

That assumption is mistaken. In its October 8, 2025 article on Claude Code security, Anthropic said it had open sourced its sandboxing code to make it easier for other teams to build safer agents. The company also said it believes that other AI companies should consider adopting the technology in order to enhance the security posture of their own agents. Anthropic invited developers who are building their own agents to check out the open-sourced sandboxing code and consider integrating it into their work.